**Worked example: a weekly scan with an environment and a deployment**

A team wants a Claude Managed Agents agent, `agent_abc123`, to run a scan every week. Both requests below belong to the Managed Agents beta and need the `anthropic-beta: managed-agents-2026-04-01` header.

Sessions run in an environment, so that comes first. CreateEnvironment requires `name`. It also takes an optional `description`, a `metadata` object and a `config` object:

```json
{
  "name": "scan-env",
  "description": "Environment for the weekly scan",
  "config": {
    "type": "cloud",
    "networking": { "type": "limited" },
    "packages": { }
  },
  "metadata": { "key": "value" }
}
```

The team picked `cloud` for `config.type`, where the alternative is `self_hosted`. For `networking.type` they chose `limited` over `unrestricted`. Networking is a union type, so the SDK types give the full shape of each variant.

Next comes the deployment, the object that fires sessions on a schedule:

```json
{
  "name": "Weekly compliance scan",
  "agent": "agent_abc123",
  "environment_id": "env_abc123",
  "async_tools": { "type": "enabled" },
  "initial_events": [
    { "type": "user.message", "content": [{ "type": "text", "text": "Run the weekly compliance scan." }] }
  ],
  "schedule": {
    "type": "cron",
    "expression": "0 20 * * 5",
    "timezone": "America/New_York"
  }
}
```

Of these fields, `agent` and `environment_id` are the required ones, and `agent` takes any shape that CreateSession takes. The `schedule` object has three parts: `type` set to `cron`, the cron `expression`, and the `timezone`.

To confirm the schedule means what they intended, the team reads `schedule.upcoming_runs_at` in the response, which lists the next fire times. The response also reports `status` and `paused_reason`.